Looking over a test run, the founder of a pet-grooming booking service notices that the first Claude API request with cached tool definitions cost more than an uncached one. She wonders whether to switch the setting off before launch.

That first request is where the cache gets written. With prompt caching on Claude Platform, cache writes carry a 25 percent markup over base input pricing, so storing the tool definitions costs a quarter more than sending them normally. The markup pays back on the second request that hits the cache.

Her booking assistant sends the same definitions on request after request, so the cached prefix will be reused well past that point. For a high-volume agent with stable definitions, enabling caching on them from the start is a reasonable first step. The saving depends on later requests actually hitting the cache.